Channels is a Claude Code feature for asking Claude something from your phone through Telegram, Discord, or iMessage. The work itself runs on your own machine. It sits alongside the Claude app for iOS and Android as a way to reach Claude Code from a phone: the app connects to cloud sessions, projects, and Remote Control sessions, while Channels goes through one of those three messaging services.